# Worked Example: Looking Up a Failed Zoom Cobrowse Connection

A developer integrating the Zoom Cobrowse SDK finds that an agent cannot connect to a customer's co-browsing session. The developer turns to `zoom-cobrowse-sdk`, the reference skill in the partner-built Zoom plugin for Claude (repository anthropics/knowledge-work-plugins).

**Step 1: Find the right documents.** For session connection problems, the skill names three starting points: its common-issues guide (`troubleshooting/common-issues.md`), its error-code guide (`troubleshooting/error-codes.md`) and the `session_error` session event, covered in `examples/session-events.md`.

**Step 2: Translate the number.** Suppose the code is 1011. The skill identifies it as SESSION_JOIN_FAILED, a session error. A 1001 would have meant SESSION_START_FAILED, and a 1016 would have meant NETWORK_ERROR, both in the same session category.

**Step 3: Recognize the neighboring codes.** Other numbers lead to other entries. The skill lists these session errors:

| Code | Name |
|---|---|
| 1004 | SESSION_COUNT_LIMIT |
| 1012 | SESSION_CUSTOMER_COUNT_LIMIT |
| 1013 | SESSION_AGENT_COUNT_LIMIT |
| 1015 | SESSION_DUPLICATE_USER |

A separate category covers the session PIN. Had the developer seen 1006, the entry to read would be SESSION_JOIN_PIN_NOT_FOUND. The remaining PIN errors are SESSION_PIN_INVALID_FORMAT (1008), SESSION_START_PIN_REQUIRED (1009) and SESSION_START_PIN_CONFLICT (1010).

**Step 4: Check whether a refresh is involved.** If the trouble appears after a page reload, the skill sends the developer elsewhere. Page refreshes are handled in its auto-reconnection example (`examples/auto-reconnection.md`) and in the session-recovery part of its session lifecycle guide (`concepts/session-lifecycle.md`).